# Code review: a version history report for a Claude Enterprise plugin

A teammate submitted this Python SDK script, which calls the Plugins API (Claude Enterprise only) with an Enterprise Admin API key.

```python
import anthropic

client = anthropic.Anthropic()
plugin_id = "plugin_01Hq3vX8kZcN2mB7pR4tY9wL"

versions = client.organization.plugins.versions.list(plugin_id, limit=50)
for version in versions:
    print(f"{version.id}: {version.manifest_version}")

release = client.organization.plugins.versions.retrieve("1.5.0", plugin_id=plugin_id)
```

**The loop is complete as written.** The author asked whether `limit=50` cuts the report off at 50 versions. It does not, because `for version in versions:` fetches further pages automatically as they are needed. Any `limit` from 1 to 1,000 is accepted.

**No sorting is needed for a newest-first report.** The call maps to `GET /v1/organizations/plugins/{plugin_id}/versions`, which orders by `created_at` descending. The first line printed is the version that the plugin's `latest_version_id` points to. The `read:plugins` scope is sufficient.

**The final call fails with `400`.** `"1.5.0"` is a `manifest_version` value, and the `{version}` path segment expects an ID with the `pluginver_` prefix. Pass an ID printed by the loop, or pass `"latest"`, which this endpoint accepts. A prefixed ID that is not a version of this plugin gives `404` instead.

```python
release = client.organization.plugins.versions.retrieve("latest", plugin_id=plugin_id)
```

**Consider more columns.** Each version object has `release_notes`, the text sent with the upload and shown in claude.ai's version history, and `created_by`, which identifies the uploader. It also has its own `display_name`, `description`, `manifest_version`, `content_scan`, `components` and `reach`, mirroring the fields that the plugin object shows for the version members are served.